**Blocked for the workspace, still reachable in one channel**

An administrator at a design agency blocked `uploads.example.com` for the whole workspace, yet Claude still sends requests there from the client-projects channel. The block looks correct, and other channels respect it.

The order of precedence in Claude Tag can explain this. Domain entries are rules in a Claude Tag Bundle that allow or block requests to hosts. When several entries or credentials match one request, a channel's Bundles come ahead of its workspace's Bundles. A block entry wins at the same level, but a channel's Bundle can allow a host that its workspace's Bundle blocks.

Keeping a host blocked everywhere means checking every Bundle. Using the Claude Tag API (beta, Claude Enterprise organizations only), she lists the domain entries of each Bundle, including those attached to client-projects, and looks for one that allows the host. She reads each Bundle's credentials too, because matching credentials share the same precedence.